A support lead wants to tag forty troubleshooting articles in Confluence as how-to guides. Her other scripts all use the newer v2 API, and she can't find a call there that attaches a tag.

According to the Confluence reference in the confluence-api skill of Anthropic's claude-tag-plugins repository, there is none: these tags are labels, and labels have no v2 write endpoint yet. Adding them goes through the v1 API under `/rest/api/`, with a JSON array as the body:

```
POST /rest/api/content/{id}/label
Content-Type: application/json

[{"prefix":"global","name":"howto"}]
```

If she tags an article by mistake, removal is also a v1 call, with the label passed in the `name` param:

```
DELETE /rest/api/content/{id}/label?name=howto
```

Reading stays on v2, so `GET /api/v2/pages/{id}/labels` confirms what a page carries.